**A reference trace to compare your Managed Agents setup against**

*Can someone describe a full example trace for a Claude Managed Agents chat request with a custom tool, so I can sanity-check mine?*

In Anthropic's OpenTelemetry example, the root span (a span is one step in the trace) is the application's `POST /chat` SERVER span. Under it are four session event requests, each an SDK CLIENT span with an API SERVER child of the same name: `anthropic.sessions.events.stream`, `anthropic.sessions.events.list`, and two `anthropic.sessions.events.send`. The SDK's `anthropic.custom_tool_use list_issues` span is also under the root.

There are three `anthropic.session.turn` spans. The first starts from the user's message and ends with `requires_action`. The second runs on another thread, nested inside the first. The third starts with the tool result, under the second send.